# An event is not the content: access tiers in the Compliance API

Anthropic's Compliance API distinguishes between a record that something happened and the material that the record refers to, and it guards the two differently.

The record comes from the Activity Feed. Any key with the `read:compliance_activities` scope can call `GET /v1/compliance/activities`, whose response holds `Activity` records in `data` together with `has_more`, `first_id`, and `last_id`. With `?limit=1` the feed returns the single newest event. An excerpt of one record:

```json
{
  "actor": {
    "type": "user_actor",
    "email_address": "user@example.com",
    "user_id": "user_01TuVwXyZaBcDeFgH2JkLmN4",
    "ip_address": "192.0.2.34",
    "user_agent": "Mozilla/5.0..."
  },
  "type": "claude_chat_created",
  "claude_chat_id": "claude_chat_01CdEfGhJkMnPqRsTuVwXyZa",
  "claude_project_id": "claude_proj_01KGp4eZNug9ri4kE35RSppq"
}
```

Here `actor` answers who acted, and the outer `type` names the event. The full example record also has `id`, `created_at`, `organization_id`, and `organization_uuid`.

Chats and projects themselves are served by the content endpoints, and users and groups by the directory endpoints. Both sets require a Compliance Access Key that carries the relevant scope. An Admin API key with the feed's scope can therefore read an event like this one, yet it cannot call the chat, project, or user endpoints.

Besides the feed, only two cases fall outside the Compliance Access Key requirement. The Safety Case endpoints accept some Compliance Access Keys and Console Admin API keys. Reading a flagged message is done with an access token instead of a key.